A data-migration tool on Claude Opus 5 sends `thinking: {"type": "disabled"}` with every request. It started returning 400 errors after two changes: a "deep mode" button, and a feature that raises thoroughness for one turn of a running conversation.

Both changes touch effort, the parameter that controls how many tokens Claude spends. Claude Opus 5 rejects disabled thinking with a 400 error at `xhigh` or `max` effort, and also when a per-message effort change alters the level mid-conversation. Either of two edits avoids the error: remove the `thinking` field (`Thinking` in C# and Go), or send `thinking: {"type": "adaptive"}`.

The Messages API request body for deep mode could look like this:

```json
{
  "model": "claude-opus-5",
  "max_tokens": 64000,
  "thinking": {"type": "adaptive"},
  "output_config": {"effort": "xhigh"},
  "messages": [{"role": "user", "content": "Plan the schema migration."}]
}
```